Work deferred during a port and marked `BUG(port)`, `TODO(port)` or `PERF(port)` is cleared once the Step 6 done-gate for behavior matching has been passed. Fixes are not bundled: every one is a separate flagged change, and a re-run of the parity check is its proof. In the Claude Code Migration Kit, the prompt for this cleanup is `prompts/06-post-parity.md`.